**Q: Can I see how much Zoom API quota I have left from an ordinary successful response, or only once I've been throttled?**

An ordinary response shows it. The rate-limits reference in the Zoom Plugin, a partner-built Claude plugin in Anthropic's knowledge-work-plugins repository, says every Zoom API response includes rate limit headers. `X-RateLimit-Category` names the category: Light, Medium, Heavy or Resource-intensive. `X-RateLimit-Type` is `QPS` for a per-second limit or `Daily-limit`. `X-RateLimit-Limit` is the maximum number of requests in the current window, and `X-RateLimit-Remaining` is the number left in that window. The reference's example of a normal response is:

```
X-RateLimit-Category: Medium
X-RateLimit-Type: QPS
X-RateLimit-Limit: 60
X-RateLimit-Remaining: 55
```

Here 55 of 60 requests remain in a per-second window.